**One-line tool summaries leave Claude with open questions**

"Gets the stock price for a ticker." says too little about how a tool behaves or when it applies. A developer who wants better tool use from the Claude API should expand such a line to 3–4 sentences at minimum, going beyond that when the tool is complex. No other factor comes close in its effect on tool performance, which makes the tool's `description` field the place to begin.